Anyone preparing to retire a Model Context Protocol (MCP) feature has four things to write down: the feature's name with links to the specification prose and, where applicable, its `schema.ts` definition; the reason, argued against the deprecation criteria; the migration path, or an explicit statement that none is needed; and the minimum number of months it stays Deprecated. These go into a deprecation Specification Enhancement Proposal (SEP), for which SEP-2577 serves as a worked example.